While browsing a proof-checking guide from Anthropic, a software engineer who solves contest problems on weekends gets confused by the numbering. It jumps from 6 to 10 to 17, and he suspects that part of the document has gone missing.

The guide is "Verifier Patterns — Olympiad Subset", the file `verifier_patterns.md` in the math-olympiad plugin of the claude-plugins-official GitHub repository, and it is a selection from a larger collection. The file states that it draws on 59 patterns from real research sessions and holds the 13 that "need no grep/fetch/compute." That choice follows from its intended user, a verifier who has no tools and only reasoning. Each of the 13 is a mental check on a candidate proof, so he can apply all of them without searching files, fetching anything or running a calculation.